Last week an engineer at an insurance broker began replacing the certificate authority (CA) on the MCP tunnel that links Claude Enterprise to a quoting tool, and never finished. Now a token has leaked. His list of printed CA fingerprints is one short of what the Owner sees under **Certificates**.

The tunnel's proxy can use an old CA that the fingerprint command doesn't print. With the Owner's help, add the old fingerprint from your records to the list of expected CAs in either case:

- A CA replacement failed or isn't finished, or a CA was lost, and a proxy, including one on an added host, might still serve the old server certificate.
- An install that has ever connected to this tunnel prints nothing, or prints a fingerprint that an Owner doesn't find under **Certificates**.

His unfinished replacement fits the first case if a proxy might still serve the old certificate.